Cache reads in Claude prompt caching cost much less than uncached input tokens, at a price that differs by model, and this can make a longer prompt the cheaper one. A prompt under the model's minimum cacheable length is never cached and is billed as regular input on each request. When such a prompt is reused often and is only slightly too short, expanding it to reach the minimum is worth considering, because the longer version can cost less overall.